Three kinds of data get routed by only two controls when a workspace uses Enterprise Frontier Safeguards, which is in beta. Readable prompt and response copies (Transcripts) always share a bucket with Safety Cases and can't be selected separately, so one control, **Safety Case and Transcript storage**, covers both. Prompts, responses, and model reasoning encrypted in Anthropic's format have a required control of their own, **Sealed Safety Data storage**, which lists nothing but storage that you own. Both controls are on the **Enterprise Frontier Safeguards** card.